**The short path for a proxy that passes encrypted traffic through**

A game studio wants Claude to read from its bug-tracker MCP server using an MCP tunnel in Claude Enterprise. All outbound traffic in the office goes through a web proxy, and the build engineer has blocked out a week to collect certificates and rebuild container images. Then the network administrator mentions that the proxy relays encrypted connections without decrypting them.

That detail removes most of the work. When the network's HTTP forward proxy doesn't intercept TLS, the MCP tunnel needs only three steps:

1. Set the forward proxy's address, which the tunnel stack's setup component and tunnel client read from the `HTTPS_PROXY` environment variable.
2. Configure the forward proxy.
3. Continue the deployment.

Choosing what the proxy inspects and adding its certificate authority (CA) to images are tasks for proxies that intercept TLS, so the studio skips them.